A textbook editor wants AI agents to draft and revise a chapter while several checks on different qualities run at the same time, and assumes he must choose one design or the other. Anthropic's article "Common workflow patterns for AI agents—and when to use them" (March 5, 2026) says its three patterns aren't mutually exclusive and can be nested as complexity demands. The patterns are sequential (fixed order), parallel (independent tasks at once) and evaluator-optimizer (generate, evaluate, refine). An evaluator-optimizer workflow might use parallel evaluation, with multiple evaluators assessing different quality dimensions simultaneously. A sequential workflow might include parallel processing at certain stages, where multiple independent operations happen before the next step begins. The editor's design is the first combination: one generator and several evaluators working at once.